Stopped installs count when you decide whether your certificate authority (CA) can be revoked on a Claude Enterprise MCP tunnel that was used by mistake. One of them, or a running install there, may share the CA with the install whose domain or ID you corrected, and a match means the CA stays on that wrong tunnel. To find out before anything is revoked, check your install and all of that tunnel's installs, each under its own name, by printing and comparing their CA fingerprints.